**Q: Three shifts, crossing midnight. Which day gets the output in the Claude for Manufacturing morning report?**

That depends on how your site is configured. The daily-production-report skill in Anthropic's Claude for Manufacturing plugin does not apply one fixed answer to every plant. When three shifts cross midnight, the production-day attribution rule, meaning the rule that decides which production day the work counts toward, is configured per site. The skill also requires the morning report to state which convention is in use, so a reader can find the applicable rule on the report itself.